Headcount, total gross and cash leaving the account are the three numbers shown as stat tiles on the payroll page an owner reviews. The rest of the HTML layout gives each employee one row, with hours and pay in tabular-nums and a pill marking each flag next to the person concerned. A separate panel explains blockers in plain English, and it appears when Gusto reports any. This house-style run sheet is the default visual artifact of payroll-prep, a skill in Anthropic's small-business plugin.